A marketing lead hears that the legal department had Claude turn its playbook into a standards guide for a Project, and now gets consistent contract reviews. Her own problem is similar: five writers use Claude, and the copy comes out in five different voices.

The method isn't limited to law. Capturing established practices so that Claude applies them consistently works in any domain that has such practices. Marketing teams can document brand voice, finance teams can capture reporting standards, and research teams can codify methodology.

Following the legal pattern, she would give Claude her reference materials, ask for a standards guide and project instructions, upload the guide to Project knowledge, and paste the instructions into the custom instructions field. Claude then references that material in every conversation within the Project.